**The two telemetry destination actions that follow the route's workspace**

`RemoveTelemetryDestinationWorkspace` and `AddTelemetryDestinationWorkspace` differ from the other seven telemetry destination IAM actions on Claude Platform on AWS: they are not account-scoped. Each applies to the workspace given as `{workspace_id}`, and only on a destination whose **Workspaces** option is **Selected**.

```text
AddTelemetryDestinationWorkspace
  POST /v1/organizations/telemetry_destinations/{id}/workspaces/{workspace_id}
RemoveTelemetryDestinationWorkspace
  DELETE /v1/organizations/telemetry_destinations/{id}/workspaces/{workspace_id}
```